**I set `upload_roots=["/task/uploads"]` on `BetaLocalFilePolicy` and figured the directory could be created later. Uploads from the browser toolset in the Python SDK are refused. Why?**

Create the directory first. `BetaLocalFilePolicy` is the upload check that the Anthropic Python SDK ships for `browser_toolset_20260801`, and `upload_roots` lists the directories it allows uploads from. A missing root grants nothing.

Two more rules can cause a refusal once the root is in place. The file itself must exist to be uploaded. A symlink below a root must be relative and must stay in that root, so an absolute link, or one that points outside the root, doesn't qualify. These paths are judged on the machine that runs the SDK, so check there, and mount the roots at the same path in the browser's container.